**Worked example: one expense-checking service on three cloud platforms**

A team has a service that checks budget compliance across 20 employees. It uses programmatic tool calling, so Claude writes one script in the code execution container that runs every lookup and returns only the employees over their limits. The service runs on the Claude API with Claude Mythos 5.1 through the Messages API. The team now wants a single model that also works on the other three platforms offering the feature: Claude Platform on AWS, Claude Models on Google Cloud (Anthropic managed), and Microsoft Foundry (hosted on Anthropic).

**Step 1: Google Cloud and Foundry.** These two share one list of eighteen models for programmatic tool calling: Claude Fable 5.2, Fable 5.1 and Fable 5; Claude Mythos 5.2, Mythos 5.1 and Mythos 5; Claude Opus 5.6, Opus 5.5, Opus 5, Opus 4.8, Opus 4.7, Opus 4.6 and Opus 4.5; Claude Sonnet 5.6, Sonnet 5.5, Sonnet 5 and Sonnet 4.6; and Claude Haiku 5.5. Claude Mythos 5.1 is on it.

**Step 2: AWS.** Claude Platform on AWS lists fifteen models: Claude Fable 5.2, Fable 5.1 and Fable 5; Claude Opus 5.6, Opus 5.5, Opus 5, Opus 4.8, Opus 4.7, Opus 4.6 and Opus 4.5; Claude Sonnet 5.6, Sonnet 5.5, Sonnet 5 and Sonnet 4.6; and Claude Haiku 5.5. No Mythos model appears, so Claude Mythos 5.1 fails the requirement.

**Step 3: Choose from the overlap.** All fifteen AWS models are also supported on the Claude API, Google Cloud and Foundry. The team selects Claude Opus 5.6 (`claude-opus-5-6`) and uses it on all four platforms.